**Could an MCP server's reply help a later call get through?**

That is possible in Claude Managed Agents when the server is evaluating tool calls. A response from an MCP server has no standing as a command and is not taken for the developer's intent; it is session content that the server assesses. Even so, its wording may shift a decision, including in the permissive direction. The same holds for a tool result, a fetched webpage, or a message passed between session threads. The policy that performs this evaluation is `auto`.